**Repositories behind the Zoom plugin's Rivet SDK skill**

The Rivet SDK skill is part of the partner-built Zoom plugin for Claude, which lives in the GitHub repository anthropics/knowledge-work-plugins and helps plan, build and debug Zoom integrations. The skill validated its guidance on Zoom Rivet against four Zoom repositories:

- `zoom/rivet-javascript-sample`
- `zoom/isv-rivet-starter`
- `zoom/Rivet-Server-Sample`
- `zoom/rivet-javascript`

Its notes on confirmed patterns and observed drift come from that validation.